Adapting an old board consent to a new action requires knowing both what to carry over and what has changed. The reusable material is the earlier document's resolution and authorization language, the structure of its recitals, and its specific conditions or carve-outs. The changes are the points where the earlier action differs from the present one, which the draft must update. Pulling out the first and recording the second are the closing tasks of the Step 2 repository search in Anthropic's claude-for-legal written-consent skill.